The Customer Analysis paragraph of the S&P Global Corp Dev tear sheet addresses four topics: customer concentration; customer type, meaning enterprise, SMB (small and medium-sized business) or consumer; contract structure, meaning subscription, transactional or license, if known; and geographic mix. Where data is sparse, the tear-sheet skill tells Claude to write what it can infer from the target's business description and its relationships.